"Note-saving tool with Pydantic and Anthropic tool use" is a Claude Cookbook recipe, published April 12, 2024, that shows how to create validated tools for type-safe Claude tool use. It is written in Python with the Anthropic SDK and Pydantic, a library whose models describe an expected schema. The worked example is `save_note`, a client-side tool, meaning that Claude requests the call and the developer's own code runs it. The tool saves a note with its author and metadata, and Pydantic models check the input that Claude supplies against the expected schema.